A consultant advising a furniture manufacturer is asked a simple question in a planning meeting: the company uses AWS and wants to build on Claude, so how many ways are there to do it, and what separates them?

Anthropic describes two paths for AWS customers to build on Claude models. One is the Claude Platform on AWS, generally available since May 11, 2026. The other is Claude on Amazon Bedrock, which remains available. According to Anthropic, they differ in who operates the service and in which features are available. Anthropic operates the Claude Platform on AWS, which has all native Claude API features from day one. On Amazon Bedrock, AWS is the data processor. The consultant can frame the manufacturer's decision around those two questions of operator and features.